**`alwaysLoad: true` and the first turn in Claude Code cloud sessions**

`alwaysLoad: true` is the MCP server setting that makes an exception to a cloud session improvement in Claude Code 2.1.304. In that release, a new conversation's first turn stopped waiting for the local (stdio) MCP servers of plugins synced from claude.ai. The wait is skipped unless a server sets this value:

```
alwaysLoad: true
```